Kwame, a grant writer, remembers a specific phrase from a PDF that was edited sometime after New Year's Day 2024, but not the document's title. He needs to search Google Drive by wording, type and date together.

Each field in a Google Drive API v3 `q` search has its own operators, listed in the google-drive-api skill's reference (google-drive plugin, anthropics/claude-tag-plugins). `name` and `mimeType` support `contains`, `=` and `!=`. `fullText` supports only `contains`, and an exact phrase goes in double quotes inside the single-quoted literal. The time fields `modifiedTime`, `createdTime` and `viewedByMeTime` support `<=`, `<`, `=`, `!=`, `>` and `>=`. Kwame's three conditions join with `and`:

```
fullText contains '"exact phrase"' and mimeType = 'application/pdf' and modifiedTime > '2024-01-01T12:00:00'
```

He replaces the placeholder words with the phrase he remembers, keeping both sets of quotes.